**The agent map (`/tasks`) in VS Code: loops and scheduled prompts**

The agent map, `/tasks`, in Claude Code for VS Code gained two kinds of entries in version 2.1.361, released January 6, 2027: waiting loops and scheduled prompts. Each one comes with a button to stop it.

```
/tasks
```